To maintain consistency across projects, a user can reference images, videos and other assets already held in their library. fal, a generative media platform with a listing in the Claude Marketplace, describes this organizing and reuse of assets as something its creative agent supports. The agent in question is fal Agent, which is powered by Claude.